`builtinBrowserBlockedDomains`, which keeps Claude off listed sites in the built-in browser of Claude Desktop on 3P (third-party deployments), accepts entries in the format of plain `allowedEgressHosts` entries, minus `$packageManagers`. An entry of `example.com` blocks `www.example.com` as well, but no other subdomain. The effect of `*` depends on `builtinBrowserDefaultDomainPolicy`: under `allow` it blocks every external site, and under `block` it does nothing. This configuration blocks all external sites for Claude:

```json
{
  "builtinBrowserDefaultDomainPolicy": "allow",
  "builtinBrowserBlockedDomains": ["*"]
}
```